A nightly script written by Hannah, a backend developer, prints the email address of whoever added each document to a Claude project. It crashes on a few documents because there is no creator record to read an address from.

Those cases are expected with the Compliance API's Get project document content endpoint, `GET /v1/compliance/apps/projects/documents/{document_id}`. The `user` field describes the document's creator and is either an object or null. As an object, it has `id`, the user's tagged ID, and `email_address`:

```json
{
  "user": {
    "id": "user_01WxYzAbCdEfGhJkMnPqRsTu",
    "email_address": "jane.doe@example.com"
  }
}
```

It is null under two conditions: the creator's account has been deleted, or the creator no longer belongs to an organization that the key may read. Hannah fixes the crash by checking `user` for null before reading `email_address`.